**Cowork Global instructions in the merged Claude experience**

Global instructions was a Claude Cowork setting. In the new Claude experience, which merges Cowork and chat into one entry point, it is now part of Instructions for Claude, the preferences that apply to every conversation. Find it in Settings > Your Claude, or in Settings > Account in the older Settings layout. Check that the instructions there are what you want. The merged experience is rolling out in stages on Pro, Max, and Ultra plans, and is available on Team and Enterprise plans where Chat and Cowork unified is turned on.